`validate_code` is the tool in Claude's ICD-10 connector that checks whether a code exists in the database and whether it is valid for HIPAA-covered transactions. It tells billable codes apart from category headers, which are groupings that cannot be billed. Revenue cycle teams can validate codes before claim submission to reduce denials, using a prompt such as "Is E11.9 valid for HIPAA transactions?"